An instructional coach reviewing lesson plans is tired of finding the same long academic standard pasted into section after section. She wonders how a plan can stay tied to the standard without all the repetition. The `k12-lesson-differentiation` skill in Anthropic's `k12-teacher-skills` repository has a fixed rule for this among its density requirements: Claude is told to quote the standard verbatim exactly once. Every other mention uses the standard's code plus a gist of ten words or fewer. That short form applies in places such as prerequisite grounding and forward connections, and the full standard text is never pasted in again. The rule belongs to a set written because teachers consistently flag dense walls of text.